On a genealogy site, Claude Fable 5.2 turns old family letters into short biographies. The developer knows that the Claude API can hand a refused request to a backup model on the server, and has sketched the PHP argument as a plain model-name string.

The Anthropic PHP SDK expects a different shape. `fallbacks` is a list of arrays, and each array has a `'model'` key. Server-side refusal fallback is a beta feature, so the request goes through `$client->beta->messages->create()` with the header in the `betas` named argument:

```php
$message = $client->beta->messages->create(
    model: 'claude-fable-5-2',
    maxTokens: 16000,
    messages: [['role' => 'user', 'content' => $letterText]],
    fallbacks: [['model' => 'claude-opus-4-8']],
    betas: ['server-side-fallback-2026-07-01'],
);
```

Note the double brackets around the fallback entry. This form is for providers with server-side support; elsewhere the retry happens on the client side.